**I thought strict tools meant output could never miss the schema, yet my message thread stream ended in an `error` event halfway through a tool call. What happened, and what now?**

Mismatches are rare but possible. On models later than Claude 5.5, a response that doesn't match your schema can stop with `schema_enforcement_failed`. If a stream has already sent part of a strict tool call, it can end with an `error` event instead.

On Claude API message threads (beta), both outcomes call for the same handling. Don't run the response's tool calls. Don't continue the thread, even if the API stored the response. Start a new thread with a create request (`"thread": {"type": "create"}`) that leaves that response out and ends with your last message.